At a factory, an embedded-systems engineer called Henrik carries Model Context Protocol (MCP) messages over the plant's own messaging channel, which is neither HTTP nor standard input and output. He wants to limit which clients can control the test rigs, and he cannot tell which access rules apply to such an unusual connection.

The MCP authorization specification, version 2026-07-28, sorts implementations that support authorization by transport. HTTP-based ones SHOULD conform to the specification's flow. STDIO ones SHOULD NOT follow it and take credentials from the environment. Henrik's channel falls into the third group, alternative transports, which MUST follow established security best practices for their protocol.

Authorization itself remains optional in MCP. Because Henrik has chosen to support it, he is required to secure the connection according to the recognized practices of the messaging protocol he uses.